**Can I just paste my Claude Compliance API key into our SIEM forwarder config? The repo is private.**

No. Keep it out of SIEM forwarder configuration and out of source control, and store it in a secrets manager. Handle a Compliance Access Key (`sk-ant-api01-...`) the way you would handle production database credentials. The stakes are comparable: with the `read:compliance_user_data` scope, such a key can read every chat, file, project and session transcript in the organizations it covers, and with `delete:compliance_user_data` it can permanently delete chats, files, projects and code artifacts. Console Admin API keys (`sk-ant-admin01-...`), the other key type that the Compliance API uses, get the same treatment and belong in a secrets manager too.